To hand a hard mathematics problem to multi-round work in Claude Code, a user either types the full problem statement after the command or gives the path of a file that holds it. Settings in `NAME=value` form may precede the problem, and a run directory can be chosen with `DIR`. The argument hint spells out this shape:

```
argument-hint: "[NAME=value ...] [DIR=run-directory] <problem statement | problem-file>"
```

These arguments follow the command `/math-proof:siege`, which invokes the siege skill from the math-proof plugin.